Instructors at a kitesurfing school want their planning bot to fetch conditions for a beach town. Its developer explained the function's arguments in a paragraph of the prompt ("give me the city, please, always") and is looking for a more structured place to put that.

A custom tool in the Claude API carries its arguments in `input_schema`. The schema has `"type": "object"`, a `properties` map in which each argument gets a `type` and a `description`, and a `required` list naming the arguments that the tool needs. In Python:

```python
{
    "name": "get_weather",
    "description": "Get the current weather for a given location.",
    "input_schema": {
        "type": "object",
        "properties": {
            "location": {
                "type": "string",
                "description": "City and state, e.g. San Francisco, CA",
            }
        },
        "required": ["location"],
    },
}
```

Claude's call then comes back as a `tool_use` block whose `input` looks like `{"location": "San Francisco, CA"}`.